A "—" in a date cell of the deal table means that only one of a round's two dates was available. The known date is displayed, and the dash stands in for the missing one, whether that is the announcement date or the close date. Both must always appear in the table on the finished slide. The rule, headed "Dates are required," belongs to the S&P Global funding-digest skill, which generates single-slide deal flow summaries.